**Q: If a Claude Code workflow runs a hundred agents, won't all their output flood Claude's context window?**

No. A dynamic workflow is a JavaScript script that orchestrates many subagents, and the script itself holds the loop, the branching, and the intermediate results. Those results sit in script variables, so Claude's context holds only the final answer.

The other multi-step tools in Claude Code keep intermediate results elsewhere. With subagents (workers Claude spawns) and with skills (instructions Claude follows), they live in Claude's context window. Agent teams, where a lead agent supervises peer sessions, keep them in a shared task list.

Dynamic workflows are on all paid plans, Anthropic API access, Amazon Bedrock, Google Cloud's Agent Platform, and Microsoft Foundry. Pro requires enabling the Dynamic workflows row in `/config`.